**Securing a Zoom Team Chat webhook endpoint**

A webhook endpoint for a Zoom Team Chat integration should always have its incoming signatures validated, and the request header to validate with is `x-zm-signature`. In production, the webhook also has to use HTTPS, which is a requirement there. Both rules come from the Security Best Practices list in build-zoom-team-chat-app, the Team Chat reference skill of the partner-built Zoom plugin in Anthropic's knowledge-work-plugins repository.